Claude Tag Bundles attach to Slack channels and workspaces, and Claude gets tools wherever one is attached. A Bundle can also load plugins into Claude's sessions. Each plugin contributes plugin components, for example skills, hooks, and MCP servers, so Claude can follow a given team's workflows in Slack. Claude Enterprise organizations, and no others, can manage these plugins from their own systems with the beta Claude Tag API.